**Restricting Claude Code's context to managed instructions**

When only the organization's managed `CLAUDE.md` and the engine's memory should stay in Claude Code's context, the project's instruction files (checked-in and private) and the person's own can be removed. The removal is incomplete in one respect: on `Read`, the engine still attaches nested `CLAUDE.md` files, since those attachments are not yet an event. The mode that does this is `managed-only`, chosen through the `instructionFiles` option of the agents-md plugin.